**Stepping back a version after a trial**

*We tried `code_execution_20260521` in staging. If we return to `code_execution_20250825`, do we have to undo parser work too?*

No. The three current versions of Claude's code execution tool (`code_execution_20250825`, `code_execution_20260120` and `code_execution_20260521`) return the same documented response blocks, so you move among them by editing the `type` string of the tool entry. In Python:

```python
tools=[{"type": "code_execution_20250825", "name": "code_execution"}]
```

What differs is capability. REPL state persistence and programmatic tool calling (calling your own tools from sandboxed code) arrive with `code_execution_20260120`, so anything that depends on them won't have them on `code_execution_20250825`. On Claude Haiku 4.5 those two features are unavailable under any version. The shared response format doesn't extend to the legacy `code_execution_20250522`, which returns a different block type.